**Sending a version, betas and a workspace ID with a vault listing**

A request that lists vaults in the Claude API can state an API version, beta values and a workspace ID, all through HTTP headers. The version is a string in `anthropic-version`. The betas form an array of `AnthropicBeta` values in `anthropic-beta`. The workspace ID is a string in `anthropic-workspace-id`. All three are optional headers of the beta List Vaults endpoint, `GET /v1/vaults`.

```bash
-H 'anthropic-version: 2026-10-21'
-H 'anthropic-beta: managed-agents-2026-04-01'
-H "anthropic-workspace-id: $ANTHROPIC_AWS_WORKSPACE_ID"
```